The social-carousel-storyboard skill belongs to Social Posts Skills - Automations.app, a plugin in the Claude marketplace. Its starting point is a coherent concept, which it turns into an accessible multi-card organic social carousel. Four elements come with the result: a narrative, slide copy, layout notes and a handoff.